Switching a TypeScript or Python client for Claude on Amazon Bedrock's `bedrock-runtime` endpoint from AWS keys to a bearer token changes the constructor and leaves `client.messages.create` as it was. For Claude Opus 4.6, install the last major SDK version before API version `2026-10-21`. The token belongs in the API key option of `AnthropicBedrock`: Python writes `AnthropicBedrock(api_key="your-bearer-token", aws_region="us-west-2")`, and TypeScript uses `apiKey`.

```typescript
import AnthropicBedrock from "@anthropic-ai/bedrock-sdk";

const client = new AnthropicBedrock({
  apiKey: "your-bearer-token",
  awsRegion: "us-west-2"
});

const message = await client.messages.create({
  model: "us.anthropic.claude-opus-4-6-v1",
  max_tokens: 1024,
  messages: [{ role: "user", content: "Suggest a name for a sailboat." }]
});
console.log(message);
```